The inventory-planner skill in Anthropic's small-business plugin says that an item with zero velocity, meaning no units sold per day, has no days of cover. Days of cover is stock on hand plus units on order divided by a sales rate, and dividing by zero gives an error or an absurd number. Claude is told to skip the calculation entirely and send the item straight to the slow-mover list with the cash tied up in it. The one exception is an item covered by a season that the owner has named.